ReadResourceRequest is the message that client code sends to a Model Context Protocol (MCP) server when it wants to read a resource, meaning a piece of information the server exposes for direct inclusion in prompts. The server answers with a ReadResourceResult. That result carries the actual content of the resource. The exchange has two steps: ReadResourceRequest travels from the client to the server, and ReadResourceResult travels back from the server to the client.